Since `true` converts into a number, numbers and booleans sent by the Anthropic SDK for Rust take their exact type. Optional values use chained setters, which usually also take an `Option`, while required ones go to `new()` in spec order as `impl Into<…>`. Two or more required values mean setting each by name through `builder()`, with no `new()`. Nor is there a `new()` when a type's sole value is nullable, a date or a boolean. In tagged unions that callers send, variants of up to four values with distinct types get functions like `ContentBlockParam::text("Hi")`. Exceptions come from the spec's `x-stainless-rust-positional-constructor`.